A file read can fail simply because the write it needed was still in progress, when both calls came from one Claude API response and were launched together with something like Python's `asyncio.gather`. Claude will issue the failed call again on the next turn. The application's part is to report the failure: return a `tool_result` for that call containing the natural error message, matched by `tool_use_id` and flagged with `is_error: true`.